**When reconnecting Remote Control is a choice rather than a fix**

Running `/remote-control` normally repairs a failed Remote Control connection in an interactive Claude Code session, but three cases call for a pause. If a different device or Claude Code session now has the session, reconnect only to reclaim it; the message is "Another connection took over this session". If it was ended or archived elsewhere, reconnect only when you want it again, and Claude Code reopens an archived one; the message is "This session was ended or archived from another device or app". A possible deletion elsewhere produces "The server no longer reports this session".